Every morning, a script maintained by Daniel, the IT person at a veterinary clinic, posts the day's schedule to a Zoom chat channel. One day it stops, and the logs say the credential it uses has expired. He wonders whether he has to set everything up from scratch.

The first step is a refresh. According to the OAuth troubleshooting guide for the Team Chat API in the Zoom plugin (partner-built, in Anthropic's knowledge-work-plugins repository), an expired access token should be refreshed using the refresh token. The access token is what accompanies API calls, and the refresh token is what the app uses to get a new one.

Daniel has his script attempt the refresh. Should that attempt fail, the guide says the user likely needs to reauthorize, so he would have the account's user go through Zoom's authorization flow again.